**How Claude Code's skill builds Managed Agents subagent teams**

For building a Managed Agents subagent team, Claude Code moved away from `coordinator` in release 2.1.309. Teams are now built with dynamic workflows turned on by default, and they are based on `multiagent_20261001`. The change was made in the `/claude-api` skill, which is the part of Claude Code that does this building.